`mcp-client-2026-09-15` is the beta that pins a remote server's tool list for the Claude API's MCP connector in multi-turn code. It replaces `mcp-client-2025-11-20` and goes on every request; in Python that is `betas=["mcp-client-2026-09-15"]`. Each assistant message must be passed back unchanged, with its `mcp_tool_listing` blocks included. Any code that reads `content[0]` has to skip those blocks. The beta is offered on the Claude API and Claude Models on Google Cloud (Anthropic managed).